Once the session tool runner for Claude Managed Agents has been created in Go, a `for ... range` statement drives it and supplies an error value on each iteration. The check on that value has two conditions: the error is non-nil, and it is not the session-terminated error. Only when both hold does the program fail. The range expression is `runner.All()`, and the exception is matched by `errors.Is(err, anthropic.ErrSessionTerminated)`.

```go
defer runner.Close()
for _, err := range runner.All() {
    if err != nil && !errors.Is(err, anthropic.ErrSessionTerminated) {
        panic(err)
    }
}
```